Lock Screen Widgets, a setting in iOS under Settings > Face ID & Passcode, determines whether private values in a custom Claude for iOS widget are hidden on a locked device. iOS hides them only if you turn this setting off. Claude tries to mark values such as money, health, and messages as private, but it can miss some. Custom widgets are made by Claude in a chat and are in beta on the Pro, Max, and Ultra plans.